**Is there any Anthropic session that shows real companies building agents on Claude Opus 4.8? I'd rather watch working products than read a feature list.**

Yes. Anthropic offers an on-demand webinar titled "Building Agents with Claude Opus 4.8: Live Demos with Letta and Browserbase." It gives an inside look at how two companies, Letta and Browserbase, are using Claude Opus 4.8 to power their agentic products, meaning products built around AI agents. People from both companies appear alongside a member of Anthropic's technical staff. Anthropic describes Letta and Browserbase as "two teams pushing the frontier of what agents can do," and lists the session as on demand on claude.com.